To find out what a particular role in a Claude Enterprise organization allows, a developer asks the Claude API for that role's list of permissions. The request needs the ID of the RBAC (role-based access control) Role, which fills the `rbac_role_id` slot in this path:

```
GET /v1/organizations/rbac_roles/{rbac_role_id}/permissions
```

This beta operation is named List RBAC Role Permissions. Organizations that are not on Claude Enterprise cannot use it, because the whole RBAC Roles API is restricted to Claude Enterprise.